An email address, a user ID, a group ID, a timestamp and a type label describe the sample member that the Claude API reference shows for an RBAC Group. In JSON they are `email`, `user_id`, `rbac_group_id`, `created_at` (for example "2024-10-30T23:58:27.427722Z") and `type`, which reads "rbac_group_member". The object appears in `data` in the example 200 response of List RBAC Group Members, part of the RBAC Groups API that only Claude Enterprise organizations can access.